**Is the JSON schema I pass for a tool treated as configuration, or does Claude's API bill it like prompt text?**

It is billed as input. Tool names, descriptions and schemas in the `tools` parameter are sent to the model, so they count toward the request's input tokens. Take this Python definition:

```python
tools = [
    {
        "name": "get_weather",
        "description": "Get the current weather for a given location.",
        "input_schema": {
            "type": "object",
            "properties": {
                "location": {
                    "type": "string",
                    "description": "City and state, e.g. San Francisco, CA",
                }
            },
            "required": ["location"],
        },
    }
]
```

The name `get_weather`, the description sentence and the whole `input_schema` all add input tokens to a Claude API request that includes this list.